**Was Opus 4.1 shut off along with Opus 4?**

*I thought the whole early Claude 4 family went out in one announcement.*

There were two announcements. The first, on April 14, 2026, deprecated Claude Opus 4 (`claude-opus-4-20250514`) together with Claude Sonnet 4 (`claude-sonnet-4-20250514`), and Anthropic retired that pair on the Claude API on June 15, 2026. Claude Opus 4.1 (`claude-opus-4-1-20250805`) wasn't part of it. Developers using that model received a separate notice on June 5, 2026, and its retirement came on August 5, 2026. Deprecation leaves a model working but no longer recommended; retirement makes requests fail. All three are now retired, so Claude Opus 4.1 isn't a fallback for Claude Opus 4. Both Opus models have `claude-opus-4-8` as their recommended replacement, and Claude Sonnet 4 has `claude-sonnet-5-5`.